**New to this. We're about to let AI help with customer replies at our small business. What does doing that responsibly look like day to day?**

Claude Academy's AI Fluency for Small Businesses course covers this under Diligence, one of the four dimensions of its 4D Framework. For an automation that faces customers, it comes down to three practices. First, review outputs before they reach customers. Second, be honest about AI's role. Third, provide a clear path to a human. Applied to your customer replies, someone on the team reads the drafts before they go out, you're truthful that AI helps produce them, and a customer who needs a person can easily see how to reach one.